**What does a Claude API citation to a PDF look like? Same as for plain text?**

The format depends on the document type. Plain text documents produce `char_location` citations, while PDF documents produce citations of type `page_location`. A PDF citation includes `cited_text`, the passage quoted from the PDF, and `document_title`, the title you set on the document block in your request. It also carries `start_page_number` and `end_page_number`, which describe the page range. This one comes from the Claude Cookbook's Citations notebook:

```json
{
  "type": "page_location",
  "cited_text": "In 2023, Amazon\u2019s total revenue grew 12% year-over-year (\u201cYoY\u201d) from $514B to $575B. ",
  "document_title": "Amazon 2023 Shareholder Letter",
  "start_page_number": 1,
  "end_page_number": 2
}
```